**Q: Was MaestrIA made by a professional developer?**

It was not. Benjamin Torralbo, a 20-year-old from Chiloé, Chile, had no prior programming experience when he built MaestrIA, which won the "Keep Thinking" Prize at the Built with Opus 4.7 Claude Code hackathon. His background is in the trade: he grew up apprenticing alongside his father, Juan Rodrigo Torralbo, a certified Maestro Mayor carpenter. Benjamin said his father has 30 years of craft and has restored UNESCO-listed churches but is still invisible to the Chilean system. MaestrIA is a web app that gives ordinary people master-level home repair diagnostics and gives skilled tradespeople a way to demonstrate their expertise.